`.with_raw_response` reads the entire HTTP body at the time the request is made in the Anthropic Python SDK. The exception is a method that streams its result, as happens with `stream=True`. Its counterpart, `.with_streaming_response`, leaves the body unread after the request and reads it only once a reading method is called, for example `.read()`, `.iter_lines()` or `.parse()`.